Turning off both web tools of an agent in Claude Managed Agents (beta) is done tool by tool, with a separate configuration object for each. In the Anthropic Java SDK, `BetaManagedAgentsWebFetchToolConfigParams.builder().enabled(false).build()` disables web fetch, and `BetaManagedAgentsWebSearchToolConfigParams.builder().enabled(false).build()` disables web search. A general-purpose or open-ended job leaves them off; they are enabled only for work that calls for the web. Each object reaches the agent toolset, `BetaManagedAgentsAgentToolset20260401Params`, through its own `.addConfig(...)` call on the toolset's builder.